**The install went through without errors, but my plugin is disabled and `claude plugin list` says `Requires "secrets-vault@your-marketplace" ~2.1.0, installed 3.0.0`. I assumed a version mismatch would have blocked the install?**

It blocks the install only when the dependency has its own repository. Your marketplace evidently references `secrets-vault` by a relative path, such as `./plugins/secrets-vault`. In that setup, when no git tag satisfies the range, Claude Code installs the marketplace's current copy of the dependency and postpones the constraint check until the plugin loads.

Here the current copy is `3.0.0`, which is outside `~2.1.0`, so Claude Code keeps your dependent plugin disabled and reports the mismatch in `claude plugin list`. For relative-path plugins, release tags belong on the marketplace repository, and the marketplace maintainer creates them.